**What does `transcript_read_server_busy` mean in a Compliance API error? Did we send too much traffic?**

You didn't. That code marks a 429 that comes from no request budget. It means too many large session transcripts are being read at once, and your organization has not exceeded the shared limit or any other limit.

The confusion is natural, because the response uses the same 429 status and `rate_limit_error` type as real rate-limit errors. Tell it apart by `error.details.error_code`, since the message text might be reworded. In Python, with the parsed JSON body:

```python
code = body["error"].get("details", {}).get("error_code")
server_busy = code == "transcript_read_server_busy"
```

Only the local session messages endpoint returns it.